In a PHP interview-practice app built on Claude's beta messages, a developer notices that two extra settings passed along with a candidate's turn are missing from the object that comes back. An enum that the app referenced for one of those settings is also no longer found under its old name.

This follows from the PHP SDK for Claude API version `2026-10-21`, where `BetaMessageParam` is a union with one class for each role. The fields `clearAt` and `outputConfig` exist on `BetaSystemMessageParam` alone. `BetaMessageParam::with()` drops both when the role is user or assistant, so set them only on a system message.

The enum moved with its field:

| Old name | New name |
| --- | --- |
| `BetaMessageParam\ClearAt` | `BetaSystemMessageParam\ClearAt` |

These beta classes are in the `Anthropic\Beta\Messages` namespace.